A newsletter service builds its HTTP requests by hand, with no SDK, and wants the name and email from each signup message in a fixed shape.

JSON outputs, a structured outputs feature of the Claude API, work in a raw Messages API call. The developer sends `POST https://api.anthropic.com/v1/messages` with the schema in `output_config.format` and `type: "json_schema"`:

```json
{
  "model": "claude-opus-5-6",
  "max_tokens": 1024,
  "messages": [
    {"role": "user", "content": "Extract the contact: John Smith (john@example.com) signed up."}
  ],
  "output_config": {
    "format": {
      "type": "json_schema",
      "schema": {
        "type": "object",
        "properties": {
          "name": {"type": "string"},
          "email": {"type": "string"}
        },
        "required": ["name", "email"],
        "additionalProperties": false
      }
    }
  }
}
```

The JSON arrives in the response's text content block, where the service reads it. If the team later adopts an SDK, its helpers set `output_config.format` automatically and parse the response into the developer's own type.